Rewriting an earlier message, swapping the tool list or revising the system prompt partway through a Claude API conversation can have a side effect on content further along. The content at risk is the later thinking blocks, the response blocks that hold a signature, an encrypted copy of Claude's full thinking. After such an edit, those blocks may no longer be valid.